**Decision guide: matching a technique to the kind of unknown**

The author of "A field guide to Claude Fable 5: Finding your unknowns" (claude.com, July 6, 2026) breaks a problem down in four ways. Known knowns are essentially what the prompt says. Known unknowns are open questions you are aware of. Unknown knowns are points too obvious to write down that you would recognize on seeing them. Unknown unknowns are matters you have not considered at all, such as how good something can be. The advice below is the author's, for work with Claude Fable 5.

**If the work is unfamiliar, ask for a blind spot pass.** A feature in a new part of the codebase, or iteration on a design, is likely to carry many unknown unknowns. You may not know which questions to ask, what good looks like, what historical work exists or which potholes to avoid. Ask Claude to find these and explain them, and tell it who you are and what you know, which the author says is usually important. The author uses the literal words "blind spot pass" and "unknown unknowns."

**If you can define your criteria only on seeing them, brainstorm and prototype.** These criteria are unknown knowns. Finding them during implementation can be relatively expensive, since a small change to a feature or spec can produce drastically different code, and the agent can find it harder to revert earlier changes.

**If you cannot describe what you want in detail, supply a reference.** Diagrams, documentation and pictures all work, but the author ranks source code highest. Point Fable at the folder of a library or design component and say what to look for, even when the language differs. Claude gets much richer detail on markup and structure than a screenshot gives.